**Q: Box shows up under Add server in the Claude Desktop configuration window, so it's bundled with the app like GitHub, right?**

No, Box is a remote template. In the in-app configuration window of Claude Desktop on third-party (3P) deployments, the **Add server** menu lists built-in servers separately from remote templates. A built-in server is an MCP server shipped inside the app and run by it on the device. A remote template only pre-fills the form for a server that runs outside the app. Box is one such template, and the Microsoft 365 remote connector is another. Watch that second one, because Microsoft 365 also exists as a built-in server (`microsoft365`), and the two are different choices in the menu.